**Q: Anthropic's "Claude for Investing Teams" webinar: which Claude tools does it demo, and on what tasks?**

The session uses Claude Cowork together with the Office Agents for four applications: Excel, PowerPoint, Word and Outlook. With those tools, the presenters walk live through four investing workflows, namely deal screening, diligence, portfolio monitoring and reporting. The webinar is aimed at investment professionals at private-markets firms and is available on demand. Besides the walkthroughs, it presents best practices for rolling Claude out to investment teams at real firms such as Apollo.